Lucía's team abandoned its automated sign-off experiment, and she removed the setup from their GitHub repository. The next week she still saw review charges and suspected that she had missed something.

Deleting the policy files or turning off Claude Approvals, the check that reports who still has to approve a pull request, does stop the billed runs that a policy starts. Code Review is a different matter: it then runs by its own settings, and those reviews are billed. That can account for her charges.

Turning Approvals off, for a repository or an organization, follows an order. Where GitHub requires approvals, turn on dismissal of stale approvals. Remove **Claude Approvals** from required checks. Turn Approvals off. Finally, dismiss Claude's approving reviews on open pull requests.